**A new setting shipped. When does it count as a latency win?**

*A teammate already added a just-released Claude Platform setting to our list of proven speed-ups. Feels premature?*

It is. First ask whether it could mean fewer calls, shorter time to first token (TTFT), fewer output tokens, faster output, or less time outside the model. If so, it's worth testing, but only as a candidate.

Next, read its documentation and classify it by what it changes: a request and display setting (like caching or streaming), a loop and output change (altering what the model sees or writes), or a tradeoff (exchanging dollars, capability or answers for seconds, like fast mode or effort). Finally, put it through the same eval as your established levers. The same steps apply to new features and models.